**Permission prompts during auto mode runs**

Auto mode, where a classifier model allows or blocks actions in place of your approval, does not remove every permission prompt from a Claude Code cloud scheduled task run (formerly a routine, in research preview). A run can still stop and wait, for example when an action matches an ask rule, which prompts even in auto mode. A prompt can also appear in the run's session once blocks reach auto mode's repeated-block thresholds. To answer it, open the run from the task's detail page.